A payments company ships two Claude-based products: a coding assistant for developers integrating its checkout, and a fraud check on purchases. It intends to offer Enterprise Frontier Safeguards (EFS) on Claude Platform through both and expects a single customer list to work.

The lists can differ. In the coding assistant, people ask for anything and receive the code Claude writes. Instructions and output are both open-ended, which makes it a promptable offering. With EFS, it could serve only eligible end customers, the term for the company's own customers.

In the fraud check, people make a purchase and see "approved" or "declined." Instructions and output are both limited, so it is non-promptable. With EFS on Claude Platform it could serve end customers who aren't eligible as well as those who are.